Oskar's team creates working directories for Claude Code through a hook, and those directories belong to no git repository. Finished background sessions pile up because every attempt to remove them is turned down.

Claude Code v2.1.216 made such sessions deletable. For a session whose worktree directory is outside any git repository, a directory that was already gone began clearing immediately. When files remain, the two removal routes differ. The `Ctrl+X` double press in agent view, the research-preview session list opened with `claude agents`, removed the directory with its files, and ran the `WorktreeRemove` hook if a hook had created the directory. It left the directory alone if another session's records also named it. The shell command `claude rm` kept such a directory whenever files remained. Oskar uses the double press when he wants the files gone too.